Yesterday a developer at a parking-garage operator created a private link to the occupancy MCP server while the Claude Console was showing the test workspace. The agent that needs occupancy data is being built in the production workspace.

MCP tunnels on Claude Platform, a research-preview feature that routes traffic to MCP servers in a private network, are workspace-scoped. A new tunnel belongs to whichever workspace is selected in the Console at creation time. To get a tunnel for production, he selects that workspace in the sidebar's workspace picker, goes to the **MCP tunnels** page (`platform.claude.com/workspaces/default/resources/mcp-tunnels`), and clicks **New tunnel**. This takes the organization's admin role.

He should also keep count before adding tunnels for more workspaces. The limit is set for the organization, which can have up to 10 active tunnels. Admins can archive tunnels as well as create them.